Where an LLM gateway finds the Auto mode data in a response to Claude Desktop depends on whether the response streams. With streaming, `content_block_start` events carry each `tool_use` block's `id`, and the `delta` object of `message_delta` carries the provider's verdicts (its decisions on actions). Without streaming, the IDs are in the `content` array and the verdicts are at the response's top level. Both must pass through as sent. The field containing the verdicts is `safeguard_results`.